**Q: Can I choose the region where Claude processes a single request? And if I leave it out, is the region just random?**

You can choose it per request, and leaving it out is not random. The Claude Messages API (`POST /v1/messages`) has an optional body parameter, `inference_geo`, which takes a string (or `null`) naming the geographic region where inference runs. When a request doesn't specify it, the API falls back to the `default_inference_geo` setting of the workspace the request belongs to. In practice, the workspace default covers every call that omits the field, and `inference_geo` is what you set on a particular call when you want to name the region explicitly.